**Can I stop one Claude Managed Agents session from spending more than $5? I was going to enter 5 as the limit.**

Yes, use a session budget, but change the number. A session budget in Claude Managed Agents puts a hard dollar cap on a single session. The budget's amount is expressed in cents, so a $5 cap is written as "500". Entering "5" would set a cap of five cents.

Anthropic classes session budgets as a tradeoff lever, one that exchanges cost for intelligence, alongside output caps, effort, and model choice. A session budget is separate from a workspace spend limit, which serves as the backstop behind all of Claude Platform's cost levers. Session budgets are documented at https://platform.claude.com/docs/en/managed-agents/budgets.